**Q: Every morning I type the same "go through my inbox and tell me what matters" prompt into Cowork. There has to be a better way, right?**

There is. Put the Legal plugin's `/brief` skill, in daily mode, on a morning scheduled task in Claude Cowork. At the time you set, it runs on its own, reads your inbox, tracker, and chat, and leaves one short memo: what's due today, what's new, and what's urgent. A prompt like this sets it up, with your own time and tools swapped in:

```
Set up a scheduled task for every weekday at 8am: read my Gmail, issue tracker, and Slack and run /brief in daily mode to write a memo with what's due today, what's new, and what's urgent.
```

If the task uses a folder on your computer, keep it on and awake with the Claude desktop app open.